**Claude Platform on AWS and the Draining status**

Claude Platform on AWS treats a retired customer-owned Amazon S3 bucket differently under Enterprise Frontier Safeguards (EFS, in beta). After you take the bucket off every workspace, it shows as **Draining**, the status for a bucket that no workspace uses now but one did. On this platform the bucket stays **Draining**. Plan to keep the bucket, and Anthropic's access to it, after your workspaces stop using it.